**If I open someone's Claude Code artifact that pulls data through my GitHub connector, does the page get my token?**

No. An artifact is an interactive web page that Claude Code publishes to claude.ai, and a connector-backed one can fetch current data through MCP connectors when you view it. The page itself never sees anyone's credentials, whether yours or the publisher's. Instead, claude.ai makes each connector call on the page's behalf.

By default those calls go through the connected tools of the viewing account, and claude.ai asks your permission before the page's first connector call. Connector calls from artifacts are available on Pro, Max, Ultra, Team, and Enterprise plans and need Claude Code v2.1.209 or later.